# Code review: `.mcp.json` for a Claude Desktop directory plugin

A teammate submitted this `.mcp.json` for a plugin bound for the `org-plugins/` directory of Claude Desktop on 3P. The file lists the plugin's MCP servers by name under `mcpServers`.

```json
{
  "mcpServers": {
    "internal-search": { "transport": "http", "url": "https://mcp.example.corp", "oauth": true, "toolPolicy": {} },
    "indexer": { "command": "bin/indexer", "args": ["${user_config.index}"] }
  }
}
```

**`internal-search`, key name.** Remote entries use `type`, set to `http` or `sse`. Rename `transport`.

**`internal-search`, extra field.** Remove `toolPolicy`. A remote entry supports `url`, `headers`, and `oauth` only, and `.mcp.json` can't set a tool policy. Tool permissions go in the managed configuration.

**`internal-search`, address.** Verify that the URL is the final one, because Claude Desktop doesn't follow redirects to another address.

**`indexer`, command.** `command` must be a program name on `PATH` or an absolute path. `${CLAUDE_PLUGIN_ROOT}` stands for the plugin's directory under `org-plugins/`, so build the path from it. `args` and `env` are optional.

**`indexer`, placeholder.** A local entry that references `${user_config.<key>}` is skipped, so drop that argument.

**`indexer`, storage.** This server runs as the user. Have it write caches and logs outside `org-plugins/`, for example in the user's home folder.

Revised file:

```json
{
  "mcpServers": {
    "internal-search": { "type": "http", "url": "https://mcp.example.corp", "oauth": true },
    "indexer": { "command": "${CLAUDE_PLUGIN_ROOT}/bin/indexer" }
  }
}
```